`memories.create`, found under `client.beta.memory_stores` in the Python SDK, can seed a Claude Managed Agents memory store before any session runs. A memory store (public beta) is a workspace-scoped collection of small text documents that persists across sessions. Seeding is optional. The call takes the store ID as its first positional argument, followed by `path` and `content` as keyword arguments. The SDK sets the `agent-memory-2026-07-22` beta header automatically. In this example, `store` is a memory store created earlier.

```python
client.beta.memory_stores.memories.create(
    store.id,
    path="/formatting_standards.md",
    content="All reports use GAAP formatting. Dates are ISO-8601...",
)
```